**Does a task stop when you leave agent view?**

Leaving doesn't end the work. Suppose you dispatch a task from Claude Code's agent view (run `claude agents`; the feature is in research preview), close the screen, and come back later. The task is listed again when you reopen agent view, because it has kept running with no terminal attached. You can step in, answer it, and step out again at any point. It is a complete Claude Code conversation, and the name for it is a background session.